A parser that fails on unknown values will break as the Claude API adds checks on replayed thinking blocks, because those later checks introduce new values. Handle the types you know, currently `thinking_dropped` and `thinking_mismatch_allowed`, and the reasons you know, and skip anything else. The rule covers both the `type` and the `reason` of entries in `input_transformations`, the preserved-thinking report that Messages API responses include under the `thinking-binding-controls-2026-08-01` beta header.